**`coworkVmIpv6Enabled`**

`coworkVmIpv6Enabled` enables IPv6 in the workspace VM (virtual machine) of Claude Desktop. It is a boolean managed configuration key, and v1.52386.0 (2026-09-10) was the release that added it. Use this name for MDM deployment through a plist or the registry. For a local configuration file or bootstrap remote configuration, the equivalent is `vmIpv6Enabled` inside the `workspace` object:

```json
{
  "workspace": {
    "vmIpv6Enabled": "<boolean>"
  }
}
```